Kwame's team ships an assistant app in which users can connect servers written by anyone. A colleague suggests skipping the confirmation prompt whenever a tool labels itself as read-only, to cut down on clicks.

That plan conflicts with the Model Context Protocol (MCP), specification version 2026-07-28. A tool definition can carry `annotations`, optional properties that describe how the tool behaves, such as `readOnlyHint` or `idempotentHint`. For trust & safety and security, a client MUST treat these annotations as untrusted unless the server they come from is trusted.

So Kwame's app cannot take a read-only label from an unknown third-party server as fact. For tools from servers the team does trust, the hints can be useful, for example in deciding whether it is safe to retry a `tools/call` request whose response was lost. Applications SHOULD also present confirmation prompts to keep a human in the loop.